Suppose you have your own MCP implementation of a tool that Claude Code already ships, such as `Bash`, and want Claude to call yours instead. In the TypeScript Agent SDK, you write a mapping from the built-in tool's name to the MCP tool's name, for example `{ Bash: 'mcp__workspace__bash' }`, and pass it as the `toolAliases` option.

```typescript
import { query } from "@anthropic-ai/claude-agent-sdk";

const result = query({
  prompt: "List the files in the workspace",
  options: {
    mcpServers: { workspace: workspaceServer },
    toolAliases: { Bash: "mcp__workspace__bash" },
  },
});
```